A yoga studio owner has already sent in some estimated tax this year and wants to know how much the next installment should be. The quarterly payment section of the estimated tax summary, as defined by the tax-season-organizer skill in Anthropic's Small Business plugin, takes total liability, subtracts payments already made, and divides the remainder by the quarters still ahead. It shows the dollar amount due and the due date.

If her total estimated annual liability is USD 18,000, she has paid USD 8,000, she has missed no quarter, and two quarters remain, the next payment is USD 10,000 divided by 2, or USD 5,000.

A skipped payment is handled visibly. The skill gives any missed quarter its own catch-up line, separate from the next payment. The summary is labeled "For review by your accountant."